Aiko works for a managed service provider and has inherited a client account full of saved handset setups, some outdated and some missing. She wants to review them, create one more and clear out the rest by script. The Zoom Phone API groups five operations for this under its Provision Templates tag, inventoried in the Zoom plugin in Anthropic's knowledge-work-plugins repository.

```
GET    /phone/provision_templates                listAccountProvisionTemplate
POST   /phone/provision_templates                addProvisionTemplate
GET    /phone/provision_templates/{templateId}   GetProvisionTemplate
PATCH  /phone/provision_templates/{templateId}   updateProvisionTemplate
DELETE /phone/provision_templates/{templateId}   deleteProvisionTemplate
```

She lists provision templates with GET on the collection path and adds one with POST on that same path. Reading, updating and deleting a single template all use the path that ends in `templateId`. The operation IDs differ in capitalization: `GetProvisionTemplate` starts with a capital letter and the other four do not.